Two people on a game studio's tools team each wrote a rule for model changes. Bashir's script approves switches to keep things quick, while Lena's refuses one particular model. They argue over which script wins when both respond to the same request.

Both scripts are `PreModelSwitch` hooks in Claude Code (v2.1.251 or later), which run before a requested model switch and can return a `permissionDecision` of `"allow"`, `"ask"`, or `"deny"`. When several of these hooks disagree, Claude Code applies a fixed precedence: `deny` > `ask` > `allow`.

Lena's `"deny"` therefore beats Bashir's `"allow"`, and the switch is cancelled. If a third teammate adds a hook returning `"ask"`, it overrides Bashir's approval and the user is asked to confirm, but it still loses to Lena's denial. That confirmation appears only for `/model` in an interactive session, and elsewhere `"ask"` counts as a refusal.